# Timeline of a security escalation under the customer-escalation skill

This sequence follows a security issue through the guidance of the customer-escalation skill in Anthropic's customer-support plugin.

**On discovery.** Potential data exposure, unauthorized access, a vulnerability report or a compliance concern goes to the security team immediately. Security escalations bypass normal tier progression, so an agent at any support level sends one directly. The report covers what was observed, who or what is potentially affected, the immediate containment steps taken, and an urgency assessment.

**When severity is set.** A security breach is rated Critical, along with production down, data at risk, or multiple high-value customers affected, and Critical issues need immediate attention. High, which needs same-day attention, covers broken major functionality, a blocked key customer or a service level agreement (SLA) at risk. Medium covers a significant issue with a workaround and important but not urgent business impact, to be handled this week.

**Every 2 hours.** For a Critical issue, support follows up internally, checking progress with the receiving team.

**Every 2-4 hours, or per SLA.** The customer of a Critical issue receives an update, even when nothing is new. The skill's sample wording is "We're still investigating — here's what we know so far".

**If the situation changes.** Support adjusts severity, whether things got better or worse. At High, internal follow-up runs every 4 hours and customer updates every 4-8 hours. At Medium, internal follow-up is daily and the customer hears every 1-2 business days.

**Throughout.** All updates go into the ticket for an audit trail. The skill's rule is "Don't escalate and forget", and support keeps ownership of the customer relationship.

**At resolution.** Support confirms with the customer, updates internal tracking and captures learnings.